# The limits of the setup file in EFS customer-owned storage

Teams that connect a Cloud Storage bucket to Enterprise Frontier Safeguards (EFS), which is in beta, get a setup file from the Claude Console and apply it with Terraform. Some later jobs are handled by applying again, and others lie outside the file's reach.

**Within reach: changed grants or settings.** When such a change stops the bucket from working, apply again with the same values. Read the plan first and check that it destroys nothing.

**Out of reach: a deleted custom role.** An apply doesn't restore it. The fix is `gcloud iam roles undelete`, run within 7 days.

**A separate command: a disabled key version.** Run `gcloud kms keys versions enable`. If the version is scheduled for destruction, run `restore` before enabling it. Any failure outside these three categories goes to your Anthropic account team.

**Out of reach: your reviewers' access.** With EFS, reviewing Safety Cases is your own team's job. The case files sit in the folder named after your Anthropic organization ID, under paths such as `<organization ID>/review-cases/<id>.json` and `<organization ID>/review-responses/<case_id>.json`. The setup file grants your team nothing there, so you add the access in Google Cloud IAM:

- To review, the team lists and reads files under `transcripts/`, `review-cases/`, `review-summaries/`, `review-notices/`, and `review-responses/`.
- To respond, the team also creates files under `review-responses/`.

Restrict read access to those five folders and create access to `review-responses/` alone.